**I'm new to Cowork. A skill from my claude.ai account works in a desktop Cowork session, but its `!` command lines turn into placeholder text. Is that because it's synced? Would a local copy fix it?**

A local copy won't change anything. In a Cowork session on your desktop, Claude Code swaps every `!` command line (the shell commands in a skill's body) for the `disableSkillShellExecution` placeholder, and it does so for every skill you supply there, synced or not.

Apart from those lines, the body of a skill synced from claude.ai behaves just as a local skill's body does in desktop Cowork. That is why the rest of your skill works while the `!` lines don't execute.